An older entry like `user_logged_out` can turn up for a member whose email domain the parent organization has not verified, even though such events are recorded only for verified domains. The explanation is timing: up to roughly 17:00 UTC on November 13, 2026, activities belonging to a member's account could be recorded for other domains too. Those earlier records were kept, and the Compliance API Activity Feed still contains them.